**Q: Our model gateway buffers streamed responses. I've been treating that as harmless on self-hosted Claude Managed Agents: worst case, the reply shows up late. Am I missing something?**

The worst case is a failed turn that may also cost money. A self-hosted Claude Managed Agents server has a limit named `limits.stream_idle_timeout`, which is 5 minutes by default. If the gateway's buffering holds a streamed reply past that limit, the server retries, and it keeps retrying until the turn fails. Each of those attempts might be billed.

The symptom to watch for is that only long replies fail. To fix it, turn off buffering in the gateway. Where that isn't possible, turn off streaming, which requires the `gateway` provider with `inference.gateway.streaming` set to `false`.